An estimator preparing a bid asks what happens when the business system cannot supply one of the inputs he needs: does the assistant abandon the live data altogether? In the Claude for Manufacturing plugin, the skills are told not to. When an input is unavailable from Infor M3, a skill uses the fallback it already has for that one input when the ERP is not connected. It must say in the output which input fell back and why, and every other ERP input still comes from M3. Routings, for example, come from the routing export while work orders still come from M3. Errors have their own instruction: if an M3 tool call returns an error, the skill is to tell the user and fall back to a file export.